The maker of a recipe-scaling app shows cooks one thing: the adjusted ingredient list. The answers are accurate and the monthly bill is acceptable. After hearing that Claude can reason before it replies, the developer wonders whether some configuration is overdue.

For this app, the default is the right choice. Thinking on Claude Platform is the step where Claude works through a problem ahead of its answer. By default, Claude thinks when a request calls for it, and the response leaves out the text of that thinking. An app that displays only answers, and whose answer quality and cost already meet its needs, should keep that default. The recipe app meets each condition. A change would make sense later if hard questions started getting shallow answers, or if the developer wanted to see how Claude reached a result.